**The draft report from Claude Cowork doesn't read like ours, and I can't tell which parts to double-check. Any tips?**

Two practices help. First, place an example you like in the working folder; Claude Cowork will match its structure and voice. For a cloud cost anomaly report, that could be an earlier report whose format you want repeated. Second, add this line to your prompt:

```
flag anything you're not confident about
```

The uncertain items are then marked in the draft, which tells you where to look first when you review it. One step addresses the style of the output and the other focuses your review.